A customer base of 580,000 health professionals and 90 million patients across Europe relies on one platform for electronic health records, diagnostic support, prescription management and AI-powered clinical solutions, along with tools for scheduling, teleconsultation and practice operations. Those figures come from the case study that Anthropic published on Doctolib's use of Claude Code. Doctolib, the large healthcare company behind the platform, has been working in European healthcare since 2013.